**Q: SSE servers in Claude Code plugins run over WebSocket and need a token header, don't they?**

No. The plugin-dev plugin's mcp-integration skill describes the SSE (Server-Sent Events) type of Model Context Protocol server differently in its quick reference: the transport is HTTP, and the authentication is OAuth. It rates SSE as best for hosted services and cloud APIs. WebSocket belongs to a separate type called ws, which is one of the types that use tokens. With SSE, the skill says Claude Code handles the OAuth flow automatically and the user authenticates in the browser on first use, so the configuration can be this short:

```json
{
  "hosted-service": {
    "type": "sse",
    "url": "https://mcp.example.com/sse"
  }
}
```